**I pay for Claude Max, so I assumed every feature was unlocked. Shouldn't I have Enterprise Search?**

A paid plan alone isn't enough for that one. Enterprise Search in Claude is available only on the Team and Enterprise plans, so Free, Pro, Max, and Ultra accounts don't include it. Despite the name, it isn't limited to the Enterprise plan, since Team qualifies too. The mix-up is easy to make because Cowork and Research have a wider reach: both are available on Pro, Max, Ultra, Team, and Enterprise. Your Max plan gives you those two features but not Enterprise Search.